Daniel, a platform engineer, has written one-off glue code for each internal system that his Claude application on Amazon Bedrock talks to. He would like to learn an open standard for these connections, including how to build both sides.

That standard is the Model Context Protocol (MCP), and the Claude Academy course "Claude with Amazon Bedrock" includes a "Model Context Protocol" module. It begins with Introducing MCP, then covers MCP clients, project setup, defining tools with MCP, the server inspector and implementing a client. Further lessons deal with defining resources, accessing resources, defining prompts and using prompts in the client.

Taking the lessons in order, Daniel meets tools first, resources second and prompts third, with the client implementation lesson placed between tools and resources. An MCP review lesson and a quiz on Model Context Protocol close the module.